"An attestation ended automatically" is the sample Security posture rule that prompts a review of the control named in a `lapsed` activity. Run it in a security information and event management (SIEM) system that stores Compliance API Activity Feed activities:

```sql
type == "org_security_control_attestation_updated"
AND action == "lapsed"
```

A match means the control's check result or current value differs from the one the attestation was saved on. It does not mean that the end date (`review_date`) passed. The activity can come late.